**An `auth_status` message showed up in my TypeScript Agent SDK stream. What is it, and what's in it?**

That's `SDKAuthStatusMessage`, which is emitted during authentication flows. Its `type` is `"auth_status"`, with no `subtype` to check. The message has a boolean `isAuthenticating`, an `output` field that is an array of strings rather than a single string, and an optional `error` string. It also carries `uuid` and `session_id`. Because `error` may be missing, test for it before using it.

```typescript
type SDKAuthStatusMessage = {
  type: "auth_status";
  isAuthenticating: boolean;
  output: string[];
  error?: string;
  uuid: UUID;
  session_id: string;
};
```